**Q: Claude on Microsoft Foundry: how do I pass my key? Bearer token?**

Use a header named `api-key`. Anthropic's curl example for the Claude Messages API on Microsoft Foundry authenticates with this line:

```bash
-H "api-key: $ANTHROPIC_FOUNDRY_API_KEY"
```

The header's value is the key itself, read from the shell variable `$ANTHROPIC_FOUNDRY_API_KEY`, with no `Bearer` in front of it. The `Authorization: Bearer` form belongs to the two Google Cloud examples, and the Amazon Bedrock example signs its request with `--aws-sigv4`. On Foundry, the `api-key` header travels with `Content-Type: application/json` and `anthropic-version: 2026-10-21` in a POST request to `https://$ANTHROPIC_FOUNDRY_RESOURCE.services.ai.azure.com/anthropic/v1/messages`.